**The Instrumentl integration for Claude has six tools, correct? Which ones?**

Correct, the Claude marketplace listing for Instrumentl, a grants integration for nonprofits, names six tools. Three of them begin with `get`: `get_current_account`, `get_grant` and `get_match`. The other three begin with `list`: `list_grants`, `list_project_matches` and `list_projects`. Going by those names, the tools deal with the current account, grants, matches and projects, with grants and matches each appearing in both a `get` name and a `list` name. All six appear under the "Tools" heading at claude.com/marketplace/plugins/instrumentl, the page whose tagline is "Find, evaluate, and manage your grants."